Two placeholders remain in Fatima's firewall manifest, and she isn't sure which internal addresses belong in them. Her goal is to let Claude Code sessions reach outside hosts through the proxy while keeping the cluster's internals out of reach.

In the NetworkPolicy for the Claude Code self-hosted Agent Proxy's pod, each range to block goes under `except`, for IPv4 and for IPv6:

```yaml
- to:
    - ipBlock:
        cidr: 0.0.0.0/0
        except:
          - <blocked-range>
    - ipBlock:
        cidr: ::/0
        except:
          - <blocked-ipv6-range>
```

Fatima's lists include the cluster's pod range and Service range, its node addresses, and its API server addresses. The cloud metadata address goes on the list as well, with one exception: it stays off when the pod's identity uses it. If she later runs the pod with a cloud identity, the endpoint that serves its credentials has to remain reachable.